**`retry: true` from a `PermissionDenied` hook**

`PermissionDenied` is a Claude Code hook that concerns a call that was refused, and it can signal a retry:

```
retry: true
```

Claude Code 2.1.331, released November 23, 2026, changed the message this value passes to Claude. After the change, it told Claude to make the refused call again only if the user had asked for that call.